**Q: Odd one: a chat got paused in the Claude Science desktop app, and the card had no Send feedback link. We use our own encryption keys. Is this a bug?**

It's intended behavior. In organizations with customer-managed encryption keys (CMEK) enabled, the Claude Science desktop app hides the **Send feedback** link on the **Chat paused** card, which appears when Claude's safeguards pause a chat.

Where that link is available, it sends safety feedback to Anthropic: the member's optional comment and a copy of the conversation, with known credential formats and email addresses redacted. Anthropic doesn't accept this feedback from organizations with customer-managed encryption keys or with HIPAA compliance.